# Rate-limit events in the TypeScript Agent SDK

When a session run through the TypeScript Agent SDK (`@anthropic-ai/claude-agent-sdk`) encounters a rate limit, it emits an `SDKRateLimitEvent`. The message has `type: "rate_limit_event"`, and its details sit in an object named `rate_limit_info`. The only required field in that object is `status`, which is `"allowed"`, `"allowed_warning"`, or `"rejected"`. Every other field is optional, including the numeric `resetsAt` and `utilization`.

## Rejections for exhausted usage

One kind of rejection has its own marker. If `errorCode` equals `"credits_required"`, the session belongs to a claude.ai subscription that has used up its included usage. The session cannot continue until the user buys usage credits.

Two booleans describe the account in that situation:

- `canUserPurchaseCredits` says whether the authenticated user is able to buy credits for the account.
- `hasChargeableSavedPaymentMethod` says whether a saved payment method is on file.

These two fields and `errorCode` belong together. All three are missing from any rate-limit event that is not a credits-required rejection, so an absent `canUserPurchaseCredits` on another event is not a "no". All three need Claude Code v2.1.181 or later.

## Warnings about a plan limit

An event that warns about a plan usage limit has `status` set to `"allowed_warning"`. On such a warning, `overageEnabled` reports whether usage credits are turned on for the account. That field needs Claude Code v2.1.295 or later.

| Situation | `status` | Fields to read | Claude Code version for those fields |
| :- | :- | :- | :- |
| Plan usage limit warning | `"allowed_warning"` | `overageEnabled` | v2.1.295 or later |
| Included subscription usage exhausted | `"rejected"` | `errorCode`, `canUserPurchaseCredits`, `hasChargeableSavedPaymentMethod` | v2.1.181 or later |